A 3D-printing service has a Mac busy with a two-day print queue, so rebooting is off the table. The developer has just added the `mnt` line to `/etc/synthetic.conf` for a quoting agent that keeps notes on materials, yet `/mnt` has not appeared.

The notes are memory stores in Claude Managed Agents self-hosted sandboxes (beta on the Claude API), which the worker process places under `/mnt/memory`. Running `apfs.util` with `-t` creates the link from the added line without a restart:

```bash
sudo /System/Library/Filesystems/apfs.fs/Contents/Resources/apfs.util -t
```

A listing confirms the result:

```bash
ls -ld /mnt /mnt/memory
```

The first line should end with `/mnt -> System/Volumes/Data/mnt`. The second should show the worker's user as the owner of `/mnt/memory`. With both in place, the developer can start the worker.